**Finding a record of Claude's outbound requests from Slack work**

An admin who wants to see the outbound requests Claude made while working in Slack can look at the **Activity** page for Claude Tag and use its **Network events** export. The requests represented there went through Agent Proxy or a self-hosted Agent Proxy, whether they came from a Claude Tag session or from a session or routine it started. Two limits apply: Anthropic's retention of these entries is best-effort, and organizations with certain compliance settings receive none. Each entry in that export is called a network event.